# How to structure meeting notes in Claude Docs without a mouse

These steps turn plain lines in a Claude Docs doc into headings, lists, and other blocks. Mac keys come first and Windows keys follow in parentheses. Return is the key that Windows keyboards label Enter.

1. **Set the headings.** Put the cursor on a line such as "Decisions" and press Cmd+Option+2 (Ctrl+Alt+2) for heading 2. The digit picks the level, from Cmd+Option+1 for heading 1 to Cmd+Option+6 for heading 6. Cmd+Option+0 (Ctrl+Alt+0) makes the line normal text.
2. **Number the agenda** with Cmd+Shift+7 (Ctrl+Shift+7).
3. **Bullet the discussion points** with Cmd+Shift+8 (Ctrl+Shift+8). To nest a point, press Tab or Cmd+] (Ctrl+]) on that list line. Shift+Tab or Cmd+[ (Ctrl+[) outdents it again.
4. **List the action items as a checklist** with Cmd+Shift+9 (Ctrl+Shift+9). When an item is finished, place the cursor on its line and press Cmd+Return (Ctrl+Enter). The same keys uncheck it.
5. **Set off special material.** Cmd+Shift+B (Ctrl+Shift+B) formats a remark as a quote, and Cmd+Option+C (Ctrl+Alt+C) makes a code block for a command someone shared. To break a line while staying in the same block, press Shift+Return (Shift+Enter).
6. **Fold sections you are done with.** With the cursor in a heading, Cmd+Option+Return (Ctrl+Alt+Enter) collapses or expands its section. The heading must have something under it.

If your notes contain a table, Tab has a different job there: it moves to the next cell, and Shift+Tab moves to the previous one.